Every time Claude Code finishes presenting a plan, Chidi, a solo game developer, clicks approve. He always says yes and wants the dialog gone.

The hook event `PermissionRequest` fires when a tool call needs a permission decision. A hook, meaning a command that Claude Code runs at that event, can answer by writing a JSON decision to stdout. Chidi adds this to `~/.claude/settings.json`:

```json
{
  "hooks": {
    "PermissionRequest": [
      {
        "matcher": "ExitPlanMode",
        "hooks": [
          {
            "type": "command",
            "command": "jq -c '{hookSpecificOutput: {hookEventName: \"PermissionRequest\", decision: {behavior: \"allow\", updatedInput: .tool_input}}}'"
          }
        ]
      }
    ]
  }
}
```

`ExitPlanMode` requires user interaction, so the allow needs `updatedInput`, or Claude Code ignores it and still prompts. The matcher must stay narrow: `.*` or an empty matcher would auto-approve every tool permission prompt, including file writes and shell commands.